# How to trace the origin of `reply_mode` for a Slack workspace

The `anthropic_beta_claude_tag_slack_workspace` data source in the public beta Anthropic Terraform provider reads a Slack workspace that an organization has connected. These steps show how to find the settings level behind its `reply_mode` value.

**Step 1: Ask for inherited values.** Set the optional Boolean `include_inherited` to `true`. The `settings` attribute then holds what applies in the workspace once the organization's Slack defaults are taken into account, and every member of `sources` names the level a value comes from.

**Step 2: Open `sources.reply_mode`.** This read-only attribute offers six nested members, one per settings level: `slack_workspace`, `slack_channel`, `slack_parent_channel`, `slack_grid_channel`, `slack_default` and `default`.

**Step 3: Read the identifier at the matching path.** The workspace and channel levels expose these read-only Strings:

```text
sources.reply_mode.slack_workspace.slack_workspace_id
sources.reply_mode.slack_channel.slack_channel_id
```

The first is the workspace's identifier and starts with `slws_`. The second is the channel's identifier and starts with `slch_`.

**Step 4: Repeat for the model setting if needed.** Equivalent paths exist under `sources.model`, with the same types and the same `slws_` and `slch_` prefixes:

```text
sources.model.slack_workspace.slack_workspace_id
sources.model.slack_channel.slack_channel_id
```

One name has two meanings in this data source. The optional `find_one_by.slack_workspace_id` takes Slack's identifier for a workspace, as found in `slack.workspace_id`, and not the workspace's `id`. The `slack_workspace_id` under `sources.model.slack_workspace` or `sources.reply_mode.slack_workspace` holds the `slws_` identifier.